**Q: I do bioinformatics and want Claude Science running code on my own laptop. Can I count on Bioconductor, GO.db included?**

Partly. When Claude Science runs code on your own computer, Claude can use Python and R with common packages, and R downloads the first time you use it. Claude can also install other Python, conda, CRAN, and Bioconductor packages that your task needs. Those downloads work when **Use the internet while making files** (**Allow network egress** in some accounts) is on.

GO.db is the problem. Bioconductor data packages, GO.db among them, don't work on your own computer yet.

A further limit applies if you run code directly on Windows: conda packages and Claude Science's built-in R don't work in that mode yet.